**Onboarding checklist: your first Voyage AI embedding call in Python**

Welcome to the search team. Our Claude-based product uses embeddings, which are numerical representations of text for measuring semantic similarity. Because Anthropic has no embedding model of its own, we use Voyage AI by MongoDB. Work through these items in order.

**1. Get a key.** Voyage AI model API keys are issued in MongoDB Atlas. Log in to Atlas, or sign up if you have no account. Open your Atlas project, choose **AI Model APIs** in the navigation bar, click **Create model API key**, give the key a name, and click **Create**.

**2. Export it.** Put the key in your shell so that it stays out of your scripts:

```bash
export VOYAGE_API_KEY="<your model API key>"
```

**3. Install the library.** We use the official `voyageai` Python package. Plain HTTP requests to the Atlas Embedding and Reranking API and Voyage AI's official TypeScript client are the other two ways to get the same embeddings.

```bash
pip install -U voyageai
```

Confirm that you have 0.3.7 or a later release, since that is the minimum for keys created in Atlas.

**4. Embed something.**

```python
import voyageai

vo = voyageai.Client()

texts = ["Orders ship within two days.", "Gift cards never expire."]
result = vo.embed(texts, model="voyage-4", input_type="document")
print(len(result.embeddings), len(result.embeddings[0]))
```

The client needs no arguments because it picks up `VOYAGE_API_KEY` automatically. If you must supply the key in code, write `voyageai.Client(api_key="<your model API key>")` instead.

**5. Check the output.** You should see `2 1024`. `result.embeddings` holds one vector for each string in `texts`, and `voyage-4` produces 1024 floating-point numbers per vector by default.